An animation studio wants to turn a senior artist's Cowork session into a step-by-step tutorial. The developer who pulls the transcript finds gaps: files that the artist moved by hand are not mentioned, and Claude's reasoning between steps is missing.

Both gaps are expected in a Compliance API local session transcript, which covers a session on a user's machine. Local sessions are captured only as their requests reach the Claude API, so on-device activity that never reaches the API is absent. The transcript shows what Claude was asked to do and what it returned: user prompts, assistant text, and tool calls with their results.

No session transcript, local or remote, includes thinking blocks or tool definitions. The tutorial can take prompts and tool calls from the transcript, while the artist supplies the manual steps.